**Q: Apart from the NCR document itself, what else does `ncr-writeup` produce?**

The Claude for Manufacturing skill lists six further outputs alongside the nonconformance report (NCR):

- A containment plan gives actions by location, ordered by urgency, with owners left blank.
- A recurrence finding lists prior related records and says whether the previous fix held.
- An escape notification draft for the customer is included when applicable.
- A structured NCR comes in exactly the shape the `root-cause-capa` skill consumes, with no transformation between.
- The register row, keyed `<site>_<ncr_ref>`, appears in the reply's summary table on every run, whether stored or not.
- The Quality Register, titled "<Site>: Quality Register", is updated in place.